Fresh conversations get sampled for every test run of a museum audio-guide chatbot on Claude Haiku 5.5, so nobody can tell whether a score moved because of a code change or because of the sample. The change under test stops the app from truncating history. That matters because Claude Haiku 5.5 has preserved thinking: the Claude API checks each replayed thinking block against the conversation that produced it.

Since the project already has an eval, the three-arm protocol fits. It treats the migration as an A/B/C experiment in which every arm uses one frozen set of inputs. Arm 1 is the current harness's existing score. Arm 2 is that harness with `drop_block` (invalid thinking is dropped, not rejected) set in the eval runner's configuration, never in production code. Arm 3 is the fixed harness, also with `drop_block`. The developer freezes the visitor conversations once and reuses them throughout.